**Q: I've been drilling Contracts cards for a few weeks with the law-student plugin and I honestly can't tell how I'm doing. Is there some kind of progress report?**

There is: the `--stats` mode of `/law-student:flashcards`, the flashcards skill in the law-student plugin of Anthropic's claude-for-legal repository. For each subject it reports the total number of cards, the bucket distribution (how cards are spread across new, learning, review and mastered), the cards due today and the cards reviewed this week.

It also highlights any card that has bounced down to `new` more than twice. The skill treats those as stuck concepts worth drilling verbally with `/law-student:socratic-drill`, the plugin's Socratic questioning skill.